After a quarter of heavy refactoring, an engineering lead at a game studio suspects that the project's written guidance for Claude no longer matches the code. Modules have moved and old ones are gone. He wants a regular check he can schedule alongside other upkeep.

The fitting tool is `claude-md-improver`, a skill in Anthropic's CLAUDE.md Management Plugin. Its purpose is to keep CLAUDE.md, the project memory file, aligned with the codebase. It does this by auditing CLAUDE.md files against the current state of the codebase. Codebase changes are its trigger, and it is meant for periodic maintenance, which matches the lead's situation. He can start it with a request like this:

```
"check if my CLAUDE.md is up to date"
```

The plugin's other tool, the `/revise-claude-md` command, serves a different need: capturing learnings at the end of a session.